**Q: Our C# app has a little status panel beside the Claude chat, and I thought it would be neat to show users what the compaction step produced. Any reason not to?**

Yes: the `Content` of a `BetaCompactionBlock` can hold secrets, so it should not be shown on screen or written to a log. This applies to the compaction beta (`compact-2026-01-12`) in the Anthropic C# SDK, where a compaction block arrives among the content blocks of a `BetaMessage`.

What the panel can safely report is whether compaction succeeded. `Content` is null when compaction failed, so a null test gives a true or false value without revealing any text:

```csharp
if (block.TryPickCompaction(out BetaCompactionBlock? compaction))
{
    Console.WriteLine($"compacted: {compaction.Content is not null}");
}
```